Files meant to be hidden stay readable on Linux when a deny pattern has a wildcard in its first path component. In Anthropic Sandbox Runtime (srt), this entry is skipped:

```json
{
  "filesystem": {
    "denyRead": ["/**/*.pem"]
  }
}
```

The same happens to `/opt*/keys/**`, and to such a pattern used as the path of a `mode: "deny"` credential file. A `denyRead` or `allowRead` glob needs a literal directory to start from, which for a relative pattern is the current directory. Only two things reveal the skip: a line under `SRT_DEBUG`, and `SandboxManager.getLinuxGlobPatternWarnings()`, which returns each such entry after the skipped write patterns.